**Will disabling external sharing permanently break our public artifact links?**

*Some teammates published Claude Code artifacts to public links. I need to pause that for a while, but I've been told everyone would have to re-share each page afterward.*

They won't have to. When an Owner on a Team or Enterprise plan turns **External sharing** back off under **Organization settings > Artifacts** in claude.ai, access through existing public links is blocked, but each artifact's audience is left unchanged. If an Owner re-enables the setting later, access through those same links resumes. Keep that in mind before switching it on again, since pages that were public earlier become viewable once more by anyone with the link, without signing in.